**Model-dependent fields in a self-written Claude retry**

Model-dependent fields are request settings that one Claude model accepts and another may refuse. They matter when your application resends a refused Claude API request to a fallback model, meaning a second model chosen to answer instead. That model runs its normal validation on the retry, the same checks it applies to any request. Forced tool use is one such setting: Claude Haiku 5.5 accepts it, and Claude Sonnet 5.5 rejects it. Review each model-dependent field against the new model before sending.